**Hosted, API-configured reviews on a cron cadence**

Some teams want a repository reviewed on a schedule but would rather configure the job through the Claude API than operate an agent loop, a workspace and a scheduler themselves. Anthropic's hosted route takes over the loop and workspace, and sessions begin at the cron cadence defined in a scheduled deployment. Choosing it means the reviewed repository is placed in the hosted session workspace. The product is Managed Agents, in beta as of August 26, 2026, and it replaces a self-scheduled Claude Agent SDK reviewer for this need.